When an MCP (Model Context Protocol) task, which carries a request's execution state, goes wrong, the client or server running it is advised to report `failed` and supply an error message wherever it can. For unexpected error conditions there is a fallback status, `unknown`. Either choice is final: together with `completed` and `cancelled`, these are the statuses that a task is forbidden to leave. SEP-1686 calls them terminal states. That proposal dates from 2025-10-20 and is kept as history of the experimental tasks feature in the `2025-11-25` specification.